A marketing agency's campaign-drafting pilot became production without anyone revisiting the copied configuration. Its self-hosted Claude Managed Agents server, on 0.17.0, still uses the literal text `<pick-a-strong-server-api-key>` as its server API key.

That string is a public sample value, and in upgrades from 0.17.0 or earlier the new release refuses to start with it. The agency should replace it on the release that is running now, at a time when no session is active. This command generates a key:

```bash
openssl rand -hex 32
```

The result goes into the `CMA_SERVER__API_KEY` setting, followed by a server restart. From then on, any client that keeps sending the sample value receives a `401` error, so each client needs the new key before it is started again.